A marketing firm's developer ported a daily Claude spending email to the newer reporting endpoints. The old request never named a time interval and still produced daily figures. The new one returns totals for the whole week.

On the legacy Claude Enterprise `usage_report` and `cost_report`, the time-bucket parameter is `bucket_width`, and it defaults to `1d`. The Usage and Cost Analytics API (beta) renames it `time_bucket_width`. It takes the same values, but it is optional and has no default, so leaving it out gives whole-range totals.

Passing the value explicitly restores daily rows. `ending_at` is required alongside it. In the Python SDK:

```python
client = anthropic.Anthropic()

rows = client.beta.organization.analytics.cost.list(
    starting_at="2026-09-01T00:00:00Z",
    ending_at="2026-09-08T00:00:00Z",
    time_bucket_width="1d",
    limit=1000,
)
```